Beatriz built a weather server that lets the client's model call lookup tools mid-conversation. When the model asks about several cities at once, her code answers only the first lookup and sends the conversation back.

She is using tools in Model Context Protocol (MCP) Sampling, where a server requests completions through a client that has declared the `sampling.tools` capability. A result with `stopReason: "toolUse"` means the model wants tools run. The 2026-07-28 specification requires the server to answer every `ToolUseContent` item with a `ToolResultContent` item whose `toolUseId` matches. A `tool_use` block with `"id": "call_abc123"` needs:

```json
{
  "type": "tool_result",
  "toolUseId": "call_abc123",
  "content": [
    { "type": "text", "text": "Weather in Paris: 18°C, partly cloudy" }
  ]
}
```

Sampling is deprecated as of `2026-07-28`; new implementations SHOULD NOT adopt it, and existing servers like hers SHOULD migrate to LLM provider APIs.